**Intake form: find your publishing path before you schedule a release**

The standard path for a Sign in with Claude OAuth app (beta) is to test it, click **Submit for review** in the Claude Console, and wait for Anthropic's approval. Answer these four items first, because any "yes" alters that path.

**☐ Will only members of your Claude Console organization sign in?**
Skip the review. On the **Settings** tab, pick your organization under **Who can link** and save; the status reads **Active** and nobody outside the organization can sign in. If a later change is reviewed, members can still sign in while it's pending. Opening the app to other people afterward can stop members from signing in until Anthropic approves it.

**☐ Does Anthropic invoice your organization?**
Publishing makes the app live immediately, so treat the publish click as the launch. Later changes aren't reviewed either.

**☐ Is your organization's default workspace in the EU?**
The Console has no way to submit the app for review from there, and the same holds for changes to the app. Get in touch with Anthropic support. Switching to another workspace doesn't help, since the Console can't send a review from anywhere but the default one.

**☐ Does the app offer Linked billing too?**
Use the Linked billing instructions for testing and publishing. This adds to the sign-in rules without replacing them: they continue to govern the app. Linked billing is available only to confidential clients, the type with a back end that authenticates the app.

If every box stays empty, use the standard path.